**The Zoom Video SDK for Flutter skill: scope and core model**

The GitHub repository anthropics/knowledge-work-plugins contains a partner-built Zoom plugin for Claude, which helps plan, build and debug Zoom integrations. One of its skills is named `zoom-video-sdk-flutter`. It serves Flutter apps that build custom real-time video session experiences with the Zoom Video SDK, and its description names four areas: the `flutter_zoom_videosdk` package, event-driven architecture, session lifecycle handling and mobile platform integration patterns.

The word "session" has a specific meaning here. The skill's first core note states that "Video SDK sessions are custom sessions, not Zoom Meetings." The thing that a Flutter app joins through this SDK is therefore a custom session, and it should not be treated as a Zoom Meeting.

Such a session moves through five stages, which the skill writes as:

```
init -> joinSession -> media/control -> leave -> cleanup
```

Initialization comes first, then the join. Media and control work happens in the middle, and the sequence ends with leaving followed by a separate cleanup stage. The document `concepts/lifecycle-workflow.md` covers this order.

For architecture, the skill points to `concepts/sdk-architecture-pattern.md`, which it summarizes as a "helper-based API surface and event model." It calls the integration strongly event-driven and draws a practical rule from that: bind listener flows early. Listeners are the parts of an app that receive SDK events, and the skill keeps its example of listener mapping and action routing in `examples/event-handling-pattern.md`.